**Qualia Connect plugin for Claude: which tools does it expose?**

Its Claude marketplace listing names eleven tools. The plugin connects an assistant to an account on Qualia Connect, where real estate agents, lenders and other parties to a closing work with their title company. Four tool names refer to orders: `get_order_details`, `list_orders`, `place_order` and `show_order_progress`. Two refer to documents, `ask_document_question` and `get_document`, and two to messages, `draft_message` and `send_message`. The remaining three are `get_current_user`, `list_title_companies` and `missing_functionality`. The listing adds that messages and orders are shown to the user in full and sent only after the user confirms.